A facilities engineer has the nightly repair-ticket file running. He notices that it names each machine but says nothing about where the machine sits, who made it or when it was installed, and asks where those details belong.

They go in a second file. Alongside the maintenance export, the specification in Anthropic's Claude for Manufacturing plugin asks IT for an asset register from the CMMS (the maintenance system), named `cmms_assets_<YYYY-MM-DD>.csv`. It has seven columns:

```
asset_id,asset_name,work_center,cell,make,model,install_date
```

The first two column names, `asset_id` and `asset_name`, also appear in the maintenance file, `cmms_maintenance_<YYYY-MM-DD>.csv`. The cadence is lighter than for that file: the maintenance export runs nightly or in step with the production-system files, while weekly is enough for the asset register.